Some of a plugin's users may run a Claude Code version that its newest release doesn't support. If they are on Claude Code v2.1.323 or later, they don't have to be cut off. The author creates a git tag for an earlier release that does support their version, and those users can receive it when they install from the author's marketplace or update from a lower version. Whether a user falls outside the newest release is decided by that release's `engines` range.